A trade journalist covering travel marketing needs a client's own words on what it feels like when an outside agency starts working faster. Anthropic's case study of JAKALA, the data and AI company headquartered in Milan, contains such a remark. One of JAKALA's luxury-cruise accounts described the new dynamic as "the feeling that our agency suddenly has the same operational tempo as our revenue management team."

The comment refers to JAKALA's hybrid agent model, in which Claude-based agents analyze campaign data and propose actions while a human pod reviews, approves and executes them. On accounts run this way, the campaign-optimization cycle shrank from 5 to 7 working days to under 24 hours. The journalist can attribute the line only to a luxury-cruise account of JAKALA, since the case study names neither the company nor the speaker.